**`"updates"` or `"summarized"`: which `display` value do I pick on Claude Opus 5.6?**

*Difference between the two?*

Both go in the `display` field of the `thinking` object in a Messages API request, and both put summaries into `thinking` blocks, which Claude Opus 5.6 leaves empty by default. They differ in what they cover.

- `"summarized"` returns summaries of the model's reasoning and of its progress updates, mixed together.
- `"updates"` returns a summary of each progress update and keeps the reasoning hidden. This value is in beta and needs the `thinking-display-updates-2026-08-18` beta header.

A progress update is any text between tool calls that's longer than a sentence or two. This Python value asks for both kinds of summary:

```python
thinking = {
    "type": "adaptive",
    "display": "summarized",
}
```

Use the summaries only for display, since they aren't the model's original wording.